A poetry-critique site lets its editors choose a model from a dropdown. The backend sends everything with worldwide routing on AWS, so the developer wants only compatible entries in the menu.

That routing is the global endpoint of Claude in Amazon Bedrock (`bedrock-mantle`), which spreads requests dynamically across all available regions. Ten models can use it:

```text
anthropic.claude-fable-5-1    Claude Fable 5.1
anthropic.claude-fable-5      Claude Fable 5
anthropic.claude-opus-5-5     Claude Opus 5.5
anthropic.claude-opus-5       Claude Opus 5
anthropic.claude-opus-4-8     Claude Opus 4.8
anthropic.claude-opus-4-7     Claude Opus 4.7
anthropic.claude-sonnet-5-5   Claude Sonnet 5.5
anthropic.claude-sonnet-5     Claude Sonnet 5
anthropic.claude-haiku-5-5    Claude Haiku 5.5
anthropic.claude-haiku-4-5    Claude Haiku 4.5
```

Claude Mythos 5.1 and Claude Mythos 5 are not among them. Access is a separate question, because Amazon Bedrock sets criteria per model. For Claude Opus 5.5, Opus 5, Sonnet 5.5 and Haiku 5.5, check Amazon Bedrock model access in the AWS console before adding the entry.